Four volunteers maintain a community garden's booking site, and each of them deploys it with slightly different settings. Their coordinator wants one Claude Code command that uses the same settings no matter who runs it or when.

A configuration-based plugin command does this. The command-development reference in Anthropic's plugin-dev plugin recommends the pattern for commands that need consistent settings across invocations. The command loads a settings file from the plugin with an `@` file reference, where `${CLAUDE_PLUGIN_ROOT}` is the plugin directory's absolute path, and adds live context through `!` bash execution:

```markdown
---
description: Deploy using plugin settings
allowed-tools: Read, Bash(*)
---

Load configuration: @${CLAUDE_PLUGIN_ROOT}/deploy-config.json

Deploy to $1 environment using:
1. Configuration settings above
2. Current git branch: !`git branch --show-current`
3. Application version: !`cat package.json | grep version`

Execute deployment and monitor progress.
```

`$1` stands for the first argument typed after the command.